Claude Sonnet 4.5 went by two IDs, `claude-sonnet-4-5-20250929` and the dateless `claude-sonnet-4-5`, and both followed one timeline. Anthropic deprecated the model on September 30, 2026 and retired it on November 30, 2026 on the platforms it operates: the Claude API, Claude Platform on AWS, Claude Models on Google Cloud (Anthropic managed) and Microsoft Foundry. Amazon Bedrock (`bedrock-runtime`) is partner-operated and sets its own schedule, and the model remained available there in a deprecated state.